A solo bookkeeper, Grace, pays for Claude Pro. She saw a larger firm run its whole monthly close from one typed command and assumed that kind of packaged, repeatable process was reserved for company accounts.

What she saw was a Claude plugin: a group of files that teaches Claude a specific job, including methodology, workflows, and tool connections. Plugins are available to all paid plans, namely Pro, Max, Ultra, Team, and Enterprise, so her Pro subscription qualifies. Grace can browse the available plugins, including the pre-built ones Anthropic publishes for roles like Finance, or build her own by selecting Customize > Plugins > Add > Create with Claude and describing her close process. One sharing option does depend on the plan: selecting Share to give a plugin to specific people is for Team and Enterprise.